A product designer reviews a prototype that a Claude agent built from her task in Notion, likes it, and tells the agent so. Later she wonders whether her praise had any effect beyond that one task, or whether someone has to write down what worked.

Notion product manager Eric Liu told Anthropic that such feedback is put to use. Every time a user says "this is a great prototype" or "this is a great PDF," that feeds into the agent's skills, which capture how the agent does its work. According to Liu, the quality keeps improving without someone manually updating the knowledge base. He was describing Claude agents in External Agents, the Notion feature built on Claude Managed Agents, where Claude also feeds lessons from merged pull requests and completed tasks back into skills.